Swapping in your own HTTP function for the Anthropic TypeScript SDK (`@anthropic-ai/sdk`) can be done globally or on a client. With no configuration, the library needs a global `fetch` to be defined. You can overwrite that global with `globalThis.fetch = fetch`, or you can hand the function to the client constructor through the `fetch` option, as below.

```typescript
import fetch from "my-fetch"; // placeholder module name

const client = new Anthropic({ fetch });
```